A bookkeeper building a small Claude Code plugin for her practice faces a page of design questions she has no opinion on. She types "whatever you think is best" and expects the build to carry on without her.

The plugin-dev command `/plugin-dev:create-plugin` anticipates that exact reply in Phase 3, Detailed Design & Clarifying Questions, where each component is specified and ambiguities are resolved. It does not treat the phrase as permission to proceed silently. The command tells Claude to provide specific recommendations and then get explicit confirmation.

So the bookkeeper receives concrete proposals for the open points and is asked to approve them. She is spared from inventing answers, but she still agrees to the design before implementation begins, which fits the phase's rule that Claude waits for the user before building.